Before recommending a study tool to her students, an academic support instructor wants to know what actually happens when one of them tries to update a saved preference.

For the law-student plugin in Anthropic's claude-for-legal repository, the answer is the `/law-student:customize` skill, which gives Claude five steps:

1. Read the config that holds the student's study profile.
2. Show the customizable map: the profile's contents, grouped, with a one-line summary of each current value.
3. Ask, "What would you like to adjust? Pick a section, or describe the change in your own words."
4. Make the change.
5. Close with: "Done. Your next output will reflect the change. Anything else? You can run `/law-student:customize` anytime."

Because the map comes before the question, a student sees the current settings before choosing what to alter.